**Q: Sign-in looks fine until the very end, then my `/token` route answers Claude with `415 Unsupported Media Type`. What am I missing?**

Most likely a form parser. Claude sends both the initial token exchange and later refresh requests with this content type:

```text
Content-Type: application/x-www-form-urlencoded
```

The `/token` endpoint for your remote MCP server must accept it, per RFC 6749 section 4.1.3. Some web frameworks default to parsing only JSON bodies, and a `415` response is the sign of that here. The fix is to register a form-urlencoded body parser for the endpoint. Keep JSON parsing available if you support Dynamic Client Registration, because `/register` uses `application/json`, so the same parser can't be assumed to cover both routes.